**Q: For token-by-token previews from Claude Managed Agents, I believe the Anthropic SDK handles the beta header itself and I don't need to set one. True?**

True, as the Chat SDK × Claude Managed Agents quickstart describes it. The `@anthropic-ai/sdk` package (1.0 or later in that quickstart) sends `event_deltas`, the query parameter that requests text fragments while a message is being written, and ships the `accumulateManagedAgentsEvent` helper. Both fall under the standard `managed-agents-2026-04-01` beta header, which the SDK adds for you. The quickstart opens its event stream with:

```ts
event_deltas: ["agent.message"]
```

Its `skill.md` adds that the streaming feature itself is still enabled per organization while the 2026-07-01 update rolls out.